Compressing an oversized Agent Skill folder will not get it onto Claude Platform. Take a directory with 35 MB of scripts and resources next to its `SKILL.md`: however small the zip archive turns out, the content still counts as 35 MB. The only fix is trimming the files themselves, because the custom Skill upload requirement is a total uncompressed size under 30 MB.